**A tool loop that survives a refused thread**

When the Claude API answers a threaded request with `thread_unsupported_request`, an agent built on the SDK's beta tool runner keeps working. The rejected turn goes out again without the `thread` field, and so do all turns after it; the runner does not go back to threading for that run. A message thread is a beta Messages API feature that holds the conversation server-side for a short time, and the runner enables it by default given a helper-equipped SDK release and a supporting platform. The fallback happens because the runner's thread is set to `continue_unthreaded`.